**Error codes of Get Skill**

`claude_code_key_creator_not_member` and `organization_on_hold` are the two error codes listed specifically for the Claude API's Get Skill endpoint, `GET /v1/skills/{skill_id}`. Both come with HTTP status 400. They are not the only possible failures: Get Skill, like any method of the Claude API, can also return the general HTTP errors.